# Arguments first, results later: what Inference hooks can see of tool use

Inference hooks give a Claude Enterprise organization's AI security server two separate views of a tool's work, and a policy has to be written for the view that holds the data it needs.

The first view is the tool call frame. It lists the calls Claude produced, each with its arguments in `input`. The verdict is indivisible: if a frame lists a web search and a CRM lookup, the server allows both or denies both. Code running in the code execution tool can also call tools, and Anthropic sends those calls in their own tool call frames before they run. Coverage has gaps, because some calls might be left out, and a response made up only of such calls generates no frame at all.

The second view is the result, which the tool call frame never contains. Output reaches the server only when it is sent back to Claude in a later prompt frame, normally as a `tool_result` block. Claude Code and Cowork add a variation: a result that arrives while Claude is working on something else can appear as a `text` block in a `user` message. Some results are swapped for a placeholder or left out.

For decisions at the call stage, the arguments are the most dependable material, since scanning the whole `input` works no matter how the tool is labeled. Where labels are used, a deny rule should fire on any single match, as a rule needing several matches passes the call when one value differs or is absent. For a tool that Anthropic defines, the label to use is `tool_info.tool_type`, a versioned string such as `web_search_20250305`, compared exactly and never split into name and date. `tool_info.toolset_name`, the name of a tool's server or group, is not a stable identifier.